A contract mobile developer named Tomás is told that Claude Code will reach Google Cloud's Agent Platform through his client's proxy. He has no Google Cloud account there and is about to file a ticket asking for one.

The proxy is an LLM gateway, which sits between Claude Code and the model provider, and it already holds the cloud credentials. What Tomás needs is a skip-auth variable, which tells Claude Code not to sign requests with the cloud provider's credentials:

```bash
export CLAUDE_CODE_SKIP_VERTEX_AUTH=1
```

He sets it along with the other Agent Platform gateway variables. The gateway setups for two more providers work the same way: Amazon Bedrock uses `CLAUDE_CODE_SKIP_BEDROCK_AUTH=1`, and Claude Platform on AWS uses `CLAUDE_CODE_SKIP_ANTHROPIC_AWS_AUTH=1`. After starting `claude` from that shell, Tomás can run `/status` and look for the `GCP auth skipped` row.